**Q: I'm pretty new to this and keep seeing "reference mapping" in some places and "label transfer" in others. I assumed they were two names for one thing. Is that right?**

Yes. The label transfer reference of the scvi-tools skill, part of the bio-research plugin in Anthropic's knowledge-work-plugins repository, treats "label transfer" as another name for reference mapping. Under either name, the method takes a model that was pre-trained on annotated reference data and uses it to predict cell types in new, unannotated query data. The alternative is to cluster the new dataset again and annotate it by hand. The skill's file says reference mapping is faster than re-clustering and more consistent across studies.